Once a Claude Managed Agents session exists on Amazon Bedrock (beta), the memory stores, S3 folders, S3 objects and existing sandbox paths attached to it are fixed. Creation time is the only chance to choose them, in the body of the Create Session request. The returned `BetaManagedAgentsBedrockSession` shows this unchangeable set in its `resources` array.